**Q: Why does `GET /v1/files` give me only 20 files? I have far more than that.**

Twenty is the default page size of List Files in the Claude API's beta Files API. The `limit` query parameter sets how many items come back per page, and it accepts any value from `1` to `1000`. Leave it out and you get `20`. To pull the largest possible page, ask for `1000`:

```bash
curl "https://api.anthropic.com/v1/files?limit=1000" \
    -H 'anthropic-version: 2026-10-21' \
    -H "Authorization: Bearer $ANTHROPIC_API_KEY"
```

If more files remain than fit on one page, the response's `next_page` cursor is non-null, and you pass it as `?page=` to continue. Note that `limit` can't be combined with the `ids[]` filter, because the two are mutually exclusive.